**`quote-build` with no geometry estimate**

`quote-build`, the skill in the claude-for-manufacturing plugin that derives hours from a geometry estimate, degrades rather than blocks when a line has neither a geometry estimate nor a current-revision routing. After Gate 3 (the estimator's approval point) in Chain 1, RFQ to quote, its hours ladder starts at closed-job actuals if they exist. Otherwise it starts at first principles, rung 4, and labels them as such. The internal sheet says that the design step did not run and why.